A writer's tool drafts long product descriptions with the Claude API. Responses start promptly but take a while to fill the page, so the developer divides the visible words by the total request time and calls the result speed.

The proper measure is output speed, in output tokens per second (OTPS). It describes how fast the response arrives between the first token and the last, and it includes thinking tokens. His calculation is off in two ways: it folds the wait before the first token into the duration, and it leaves thinking out of the count.

To compute OTPS, he takes the output tokens, thinking included, and divides them by the seconds from first token to last. The initial wait is tracked separately as time to first token. In the approximate task time, output tokens divided by output speed is the share spent generating.